**Why a hook may report a different effort level**

You pick an effort level in Claude Code, yet a hook, the handler triggered by a lifecycle event, reports another one. This happens when the model in use lacks support for your choice: the hook is given the level that ran. Timing can also surprise you, because a newly changed level may be visible to the hook ahead of the point where it starts. Both behaviors concern the `level` key of the `effort` object, which hooks receive on models with effort for events that have a tool-use context, such as `PreToolUse`.

```json
{
  "hook_event_name": "PreToolUse",
  "effort": { "level": "high" }
}
```